**`nested: overwrite` in a Claude Approvals organization policy**

`overwrite` is the default value of `nested` on a Claude Approvals organization rule, which is a rule in the `.claude/approvals.yml` file of the organization's config repository. Under `overwrite`, a repository can replace the organization's rule. If one of the repository's own rules has a `verdict` (the key that states the approvals a change needs) and applies to a file, Approvals uses that rule for the file. The replacement happens whether the repository's rule is stricter or looser than the organization's.